For a podcast show-notes generator running on Claude, a developer copies the summary score from the eval run's manifest into her report each time. It saves effort, but she has never checked how that field is calculated.

The headline number, meaning the one she will report, should be recomputed from the raw per-case results. She takes the per-instance values in `results.jsonl` and aggregates them herself, instead of trusting the manifest's aggregate field. The reason is that aggregation mixups, such as a sum reported where a mean was intended, produce spectacular phantom results. They look exactly like a breakthrough until someone hand-checks them. Doing this recomputation on the baseline is one of the checks to pass before round 1 of hill-climbing, the cycle of changing the app and re-running a fixed eval.